**Getting stray output to Claude after the call closed**

*Our video encoder reports final file sizes after I've already ended the async call. Sending them gives `was sent after the call ended`. If I drop that result, how does Claude ever learn the numbers?*

Only through some other route, since output that you drop from a Claude Messages API request is never delivered to Claude. The ended call can't carry it, because a call accepts nothing after its final result. Return the output from a later tool call instead. One example is a tool that reports the work's status: store the file sizes on your side and include them in the result when Claude calls that tool. The same approach works for output that you remove to fix other async tool errors.